**Can Claude Code run my test suite as a background job? Just the shell command, no Claude conversation.**

Yes, that's the purpose of `--exec`. It runs a shell command as a background job backed by a PTY (pseudo-terminal) instead of starting a Claude session. To launch it from your shell, pair it with `--bg`:

```bash
claude --bg --exec 'pytest -x'
```

Here `pytest -x` runs as the job itself, not as a prompt for Claude to interpret. Without `--exec`, `--bg` starts a Claude session as a background agent and returns immediately. Note that `--bg` checks workspace trust for the directory before it starts and can't be combined with `-p`/`--print`.